The tracked branch or tag is where Anthropic's directory looks for new versions of a published plugin. With a tracked branch, updating the listing means merging to that branch, and the directory picks up the commit and checks it. With a tag, a new version is released by changing which tag the submission follows, in the **Tracked branch or tag** field on the plugin's **Settings** tab in the developer portal (claude.ai/directory/manage). If the plugin's `plugin.json` sets `version`, that value should go up with every release.